An event-ticketing company runs workspaces in two AWS regions on Claude Platform on AWS and has a support lead for each. The plan is for each lead to review only the flagged messages from their own region, using an IAM statement that names that region's workspace ARN.

IAM cannot express that split for the Safety Cases API, which teams use to review messages flagged by automated safety monitoring. Its four actions (`RevealAccountComplianceReviewCases`, `RevealAccountComplianceReviewNotices`, `RevealAccountComplianceReviewItem` and `RespondToAccountComplianceReviewCase`) are account-scoped. They take `Resource: "*"` and cannot be limited to the Safety Cases of one workspace or one region.

The company drops the regional plan and grants these actions only to people it trusts with all of the organization's Safety Cases and flagged messages.